**So if Claude can't display a CAIS-cited page, the advisor still gets the citation and a link rather than a broken file, right?**

Yes. The CAIS rules in Anthropic's Claude for Financial Advisors plugin cover three cases: the result of `render_citation_page` (the tool that returns cited pages as images) was cut short, CAIS returned an error, or Claude has no way to show the page or to save it from the result itself. Claude states in one sentence which of these happened. It then gives the citation as the document carries it and the session link, where CAIS shows the thread with its citations. Claude is also told to leave no file beside the document that it could not open as the page.